**Q: I'm new to embedding Zoom meetings in a Windows app. Is there a short list of checks I can run through before I go digging in long guides?**

Use `RUNBOOK.md`. It comes with the `zoom-meeting-sdk-windows` skill in the Zoom plugin, a partner-built Claude plugin for planning, building and debugging Zoom integrations that is published in Anthropic's knowledge-work-plugins repository. The skill lists the file under its Operations heading and describes it as a "5-minute preflight and debugging checklist."

The checklist is for integrations built on the Zoom Windows Meeting SDK, the native C++ SDK for embedding Zoom meetings in Windows desktop applications. It serves both as a preflight check and as a debugging aid.